**Q: Am I right that there's more than one way to use Claude inside monday.com?**

Yes, there are four, according to an August 2026 claude.com article. The first is monday Agents, where teams build custom agents with prompts and choose Claude as the model. The second is Bring Your Own Agent (BYOA), which lets Claude Managed Agents join the platform. The third is Pre-built Agents from the monday Agents Store, which turn Claude plugins into specialized teammates. The fourth is the Claude Coding integration, where teams connect Claude in the monday dashboard and then plan and assign tasks to agents.